**Q: I copied a Claude Code plugin command from a blog post and it was rejected as unknown. How do I tell a made-up command from some other failure?**

Several plugin command spellings circulate that Claude Code doesn't have, and they usually produce a recognizable message. Inside a session it reads `Unknown command: /<name>`. In your shell, the `claude` binary prints `error: unknown command '<name>'` for a bad subcommand or `error: unknown option '<flag>'` for a bad flag.

For example, `/install <plugin>` returns `Unknown command: /install`, and `claude plugin add <source>` returns `error: unknown command 'add'`.

Not every wrong spelling triggers one of these messages. `/plugin add <source>` opens the `/plugin` panel on the **Discover** tab.